"Provide examples of the output you want" is Anthropic's advice for constraining Claude's responses, and it comes with a comparison: examples are more effective than abstract instructions. An abstract instruction describes the result in general terms, while an example shows the result itself, with its parts and their order visible. A developer deciding which of the two to put in a prompt should choose the example. For JSON that follows a schema, Anthropic points to structured outputs instead, unless the task needs more flexibility than a schema allows.